Team membership, access to published work and transfers are three areas covered by the tools of one publishing plugin for Claude. For transfers it has `acceptSpaceTransfer` and `cancelSpaceTransfer`. Access is covered by `approveSpaceAccessRequest` and `checkSpaceGrantAccess`, and teams by `acceptTeamInvitation` and `addSubTeamMember`. The plugin is Spacefast, whose Claude marketplace listing says that users can choose who can open their work.